Dynamic workflows in Claude Managed Agents (beta) let an agent start runs that handle work with many pieces, such as hundreds of documents. On the `multiagent_20261001` type they default to on, and `workflows: {"type": "disabled"}` is the only way to turn them off. Using them takes three steps: write `workflows: {"type": "enabled"}`, add a line to the `system` prompt saying when to start a run, and give the session a budget. Disable them if workflows are unwanted or the agent's cost has to stay low. The older `coordinator` type cannot start workflow runs.